**Caching flag is set, nothing cached, no warning. Can that happen?**

*I'm fairly new to the Claude API. I believed a top-level `cache_control` always stored the prompt or else complained.*

It can happen, and it happens quietly. The top-level field enables automatic caching, which aims its breakpoint (the end of the cached prefix) at the last block of the request. If that block isn't an eligible target, the system walks backward to the nearest block that is, without telling you. If the walk finds no eligible block, caching is skipped for that request.

Minimum token thresholds also apply to automatic caching, just as they do to explicit breakpoints. Setting the field is therefore no guarantee. In the Python SDK, inspect the response's usage with `print(response.usage.model_dump_json())`.